**Q: I've done plenty of OAuth work. For Zoom I save the refresh token from the first authorization and keep reusing it. That should hold up, shouldn't it?**

It won't hold up reliably. The OAuth runbook in the partner-built Zoom plugin for Claude (in the anthropics/knowledge-work-plugins GitHub repository) says to treat Zoom refresh tokens as rotating credentials. Each refresh response returns a new refresh token, and that new token must be persisted.

The runbook warns that using stale refresh tokens causes intermittent auth failures later. Holding on to the first token is exactly that pattern. Change your refresh handler so that it stores the latest refresh token after every refresh. The runbook also recommends a re-authorization fallback for the case where a refresh fails.